A developer at an architecture firm is building an internal directory that puts a badge beside each colleague who uses the firm's Claude Enterprise organization. His database draft allows several badges per person, and he is guessing at their names.

The Admin API makes the design simpler. Each member holds exactly one organization role, returned in the member's `role` field, so a single column is enough. Reads return one of five values:

- `user` is a standard member.
- `managed` is a member whose permissions come through the custom roles attached to their groups.
- `owner` is an owner of the organization.
- `membership_admin` is someone who can manage the organization's members.
- `primary_owner` is the primary owner, and an organization has exactly one.

He maps those five strings to five badges. For a `managed` colleague, the actual permissions are found by looking at the person's groups and their custom roles.